Some pages show their content only after a button is clicked or a search form is filled in, and others are rendered by JavaScript. Such pages need a real browser. The web fetch tool, which the Claude API runs by itself, currently lacks support for JavaScript-rendered sites. The option to consider is a tool that the application operates, controlling the browser and returning page text or screenshots to Claude as tool results. On Claude Platform that client tool is the browser use tool.